**Design note: the two token Secrets in a Helm MCP tunnel correction**

When a Helm install of a Claude Enterprise MCP tunnel moves to the correct tunnel's credentials, up to two Kubernetes Secrets are created, and they are named in different ways. The commands below use the default name `mcp-tunnel`; substitute your install name if it differs. By this point `tunnel.id` (and `tunnel.domain`, if wrong) is already edited in `values.yaml` and not yet deployed.

**Connect token: a new name.** This Secret is needed when the install's connect token isn't on the correct tunnel's page. Note the old Secret's name from `tunnel.connectTokenSecret`, then create a Secret whose name ends in a timestamp:

```bash
(
  printf 'Connect token: '; read -rs TOKEN; echo
  [ -n "$TOKEN" ] && printf %s "$TOKEN" |
    kubectl -n mcp-tunnel create secret generic "tunnel-connect-$(date +%Y%m%d%H%M)" \
      --from-file=connect-token=/dev/stdin
)
```

Copy the name from the `kubectl` output into `tunnel.connectTokenSecret`.

**Setup token: a fixed name.** This Secret applies when the setup component created the install's certificate authority (CA). Such a CA needs room under the tunnel maximums, so if an Owner sees two other unrevoked CAs under **Certificates**, an unused certificate on that tunnel is revoked first. The Owner then issues a setup token. Its Secret is called `tunnel-setup`, and any existing one is deleted before the new one is made:

```bash
kubectl -n mcp-tunnel delete secret tunnel-setup --ignore-not-found
(
  printf 'Setup token: '; read -rs TOKEN; echo
  [ -n "$TOKEN" ] && printf %s "$TOKEN" |
    kubectl -n mcp-tunnel create secret generic tunnel-setup \
      --from-file=setup-token=/dev/stdin
)
```

Success prints `secret/tunnel-setup created`. The data keys differ too: `connect-token` in the first Secret and `setup-token` in the second.